**Q: How should I set up an A/B latency test for my Claude API agent so that the comparison is actually fair?**

Put the current setup and the changed setup in the same run, and hold these conditions:

1. **Same tasks.** Both versions work through an identical set.
2. **Interleaved.** Alternate between the versions as the run proceeds, and don't finish one before starting the other.
3. **Warm cache.** Keep the prompt cache warm during the comparison.
4. **A representative client.** Send requests from a client that sees what production sees.

The single run matters because Claude API latency varies with traffic load and time of day. An earlier number for the current setup is therefore not a valid baseline; time it again beside the change.